**Q: What do I have to do once, before running the Managed Agents MCP server on my own machine?**

Two things: authenticate, and create an environment. For the `managed-agents/mcp-server-typescript` quickstart in Anthropic's claude-quickstarts repository, sign in with `ant auth login`, or copy `.env.example` to `.env` and set `ANTHROPIC_API_KEY`. Then use the `ant` CLI to create the environment from `environment.yaml` and save the returned ID as `CLAUDE_ENVIRONMENT_ID` in `.env`:

```bash
ant auth login            # or: cp .env.example .env and set ANTHROPIC_API_KEY
printf 'CLAUDE_ENVIRONMENT_ID=%s\n' \
  "$(ant beta:environments create --transform id --raw-output < environment.yaml)" >> .env
```

Optionally, list the IDs of the agents you want reachable in `ALLOWED_AGENT_IDS`, also in `.env`.